**MCP Tasks (SEP-2663): extension status**

Tasks, associated with Specification Enhancement Proposal SEP-2663, is an extension to the Model Context Protocol (MCP) and one of its concepts for asynchronous work that the server has not finished yet. As of the roadmap updated on 2026-11-16, it is not part of the core protocol. The roadmap expects continued work on Tasks, under the Agentic Messaging Primitives priority area, toward eventual inclusion of the extension in the core. That expectation reflects current thinking and is not a firm commitment.